**Is Claude Opus 5.5 exempt from the thinking-block history check?**

*I thought only the newest Claude models reject edited history. We run Claude Opus 5.5, so we're safe, right?*

No. The history-editing check fails a request whose system prompt, tool list or earlier messages changed since a thinking block was produced, and it covers Claude Opus 5.5. What differs is how certain the 400 is. On Claude Opus 5.5, Claude Fable 5.1, and Claude Mythos 5.1 when used outside the Claude API, Vertex and Foundry, the outcome depends on `thinking.block_binding.prefix_mismatch_behavior`, a field under the beta `thinking-binding-controls-2026-08-01`. Set to `"error"`, a failing request always returns the 400. Left unset, a failing request may return it. An edited request that succeeded once therefore tells you little about the next one.